Callbacks in the Zoom Meeting SDK for Linux execute on SDK threads, and the Zoom plugin's `meeting-sdk/linux` skill derives four thread-safety rules from that. Heavy operations should stay out of callbacks. `CleanUPSDK()` should not be called from inside a callback. Data should be handed on through thread-safe queues. Any state that is shared should be protected with mutexes.